**`https://api.anthropic.com/v1/` and the settings that accompany it**

`https://api.anthropic.com/v1/` is the base URL that points an official OpenAI SDK client at the Claude API through Anthropic's OpenAI SDK compatibility layer. Two more changes go with it. A Developer API key from the Claude Console takes the place of the OpenAI key, and a Claude model such as `claude-opus-5-6` takes the place of the OpenAI model name. When the key is a personal or service account key scoped to the organization, every request also has to carry the `anthropic-workspace-id` header. Making it a default header on the client covers all calls.